Admin API requests on Claude Platform on AWS and on Claude Models on Google Cloud (Anthropic managed) go to the platform's base URL and use the platform's credentials in place of the usual Admin API credentials. Google Cloud uses its organization-level base URL. Both platforms offer:

* Create, get, list, update and archive on `/v1/organizations/workspaces`.
* The telemetry destination endpoints.
* The beta Usage and Cost Analytics API endpoints, `/v1/organizations/analytics/usage` and `/v1/organizations/analytics/cost`.